A greenhouse controller tries to decode Claude's watering instructions after every chunk that arrives, and its log fills with parse errors. Each chunk is only a slice of the arguments, and the client is hand-written with no helper to collect them.

The Claude Messages API has a three-step contract for assembling streamed tool input manually:

1. When `content_block_start` arrives with `type: "tool_use"`, initialize an empty string: `input_json = ""`.
2. Whenever `content_block_delta` arrives with `type: "input_json_delta"`, append its fragment: `input_json += event.delta.partial_json`.
3. When `content_block_stop` arrives, parse the accumulated string.

The steps hold with or without `eager_input_streaming`, the per-tool field that enables fine-grained tool streaming. The final parse should be guarded, since the string might not be valid JSON: fine-grained streaming skips server-side validation, and a response can stop at `max_tokens` midway through a parameter.